**Directory layout of the `bigquery-skill/` example**

`bigquery-skill/` illustrates how an Agent Skill can be arranged by domain. Its `SKILL.md` supplies the overview and navigation, and a `reference/` folder contains one file for each domain:

```
bigquery-skill/
  SKILL.md
  reference/
    finance.md
    sales.md
    product.md
    marketing.md
```

Revenue and billing metrics live in `finance.md`, opportunities and pipeline in `sales.md`, API usage and features in `product.md`, and campaigns and attribution in `marketing.md`. Every file is linked from `SKILL.md` with a brief summary of what it covers:

```markdown
**Finance**: Revenue, ARR, billing → See [reference/finance.md](reference/finance.md)
```